Claude Fable 5, Fable 5.1 and Fable 5.2, along with Claude Mythos 5, Mythos 5.1 and Mythos 5.2, support structured outputs on the Claude API. Structured outputs consist of JSON outputs (`output_config.format`) and strict tool use (`strict: true`). One exception applies to these models: in a CMEK organization, neither feature is available for them. Requests made there should omit both `strict` and `output_config.format`, and the application should validate the model's output in its own code.